The first context window of a Claude task that spans multiple context windows should get its own prompt, different from the one used afterward. A context window is the space of text Claude can work with at one time, and long agent tasks can run through several of them. In that opening window, direct Claude to build a framework for the job by writing tests and creating setup scripts. Each later window can then be spent iterating on a todo-list.